**Never touched browser use before. Could someone paste a first call I can run with the Anthropic Python SDK?**

This request turns on Claude's browser use tool with `claude-opus-5-6`:

```python
client = anthropic.Anthropic()

response = client.messages.create(
    model="claude-opus-5-6",
    max_tokens=2048,
    tools=[{"type": "browser_toolset_20260801"}],
    messages=[
        {
            "role": "user",
            "content": "Open example.com/docs and tell me how to get started.",
        }
    ],
)
print(response)
```

The single `tools` entry has a `type` and no `name`. Expect the first response to end with `stop_reason: "tool_use"` and to carry browser calls rather than a finished answer. The call alone doesn't open the site, because your application has to run those calls in its own browser and send the results back.